**Q: I switched Git branches, which changed a bunch of files in `.claude/skills/` and `.claude/commands/`. My Claude Code `ConfigChange` hook fired once, and `file_path` was a directory. Shouldn't it fire per file?**

There's no per-file guarantee. When several skill, command, or agent files change together, and a branch switch is a typical cause, Claude Code can run your `ConfigChange` hook a single time for the whole group.

On such a run, `file_path` names either one of the changed files or the folder that contains them. Write the hook so it accepts a folder path in that field, and don't treat a single file path as proof that only that file changed.